**Claude Max, Ultra, and Team: monthly API credits**

Claude Max, Claude Ultra, and Claude Team are the three plans that started to include API credits on October 7, 2026. The credits are monthly, and they are claimed by following the steps on the page titled "API credits for Max, Ultra, and Team plans." The announcement of that date named these three plans and no others.